Moving a codebase to a newer version of the technology it already uses is a different job from rewriting it in another one. Anthropic's code-modernization plugin approaches such a move by first listing the differences between the two versions and taking a measured baseline. A single pilot unit is migrated next, and the remaining code follows according to a playbook. This workflow, part of version 1.0.0, is the `modernize-uplift` command.